Consider a Claude response that stopped at `max_tokens` and returned a resumption token, the value used to continue the turn. The application resumes with a different `thinking.block_binding` value, a setting that the beta feature Resumable Messages lets it change. If the new value means Claude now sees different blocks, the Claude API answers with `resumption_request_changed`. A token from a server timeout stop gets the same result, and other changed fields can trigger it too.